**A teammate insists that `agent.thinking` in Claude Managed Agents holds the model's chain of reasoning and that we just need to parse it correctly. True?**

No parsing will get reasoning out of it. `agent.thinking` is a progress signal: it says that the agent is thinking, and it carries none of the thinking content. A reasonable use is to switch on a "thinking…" indicator in your interface.

The text that the agent produces arrives in `agent.message` events, so those are what you render for the user. By default each `agent.message` is buffered and emitted after the model request that produced it finishes. To show text as it is generated, opt in to live previews in the Python SDK:

```python
stream = client.beta.sessions.events.stream(
    session_id=session.id,
    event_deltas=["agent.message"],
)
```